Every time Hana's code-review bot looks at a file, an approval request pops up, and she clicks yes forty times per run. She wants lookups to go through silently.

The Claude Agent SDK handles this with `allowed_tools` in Python or `allowedTools` in TypeScript, which auto-approves the tools listed. In Python she sets this field on `ClaudeAgentOptions`:

```python
allowed_tools=["Read", "Glob", "Grep"]
```

Those three tools then run without prompting, with some exceptions such as reads from network paths. The list does not remove anything, though. Tools she left off, `Edit` or `Bash` for example, are still available to Claude. When a call to one of them needs approval, it falls through to the permission mode and to `canUseTool`, her approval callback. To block a tool outright she needs the separate `disallowed_tools` option.